**Fields of `mcp_tool_listing`: `mcp_server_name` and `tools`**

An `mcp_tool_listing` block has an `mcp_server_name` that identifies an MCP connector server and a `tools` list describing what that server offers. The Claude Messages API places one such block at the start of the response for every server whose tool list it fetched when a server is added mid-conversation (beta). The first content item therefore may not be text, so branch on `type`. In this Python loop, `response` is the result of `client.beta.messages.create`:

```python
for block in response.content:
    match block.type:
        case "mcp_tool_listing":
            print(block.mcp_server_name, [tool.name for tool in block.tools])
        case "text":
            print(block.text)
```